**Q: How do I pin a device to its MDM profile so Claude Desktop never picks up an admin console configuration? A couple of machines have already moved.**

Set `deploymentMode` in the device's managed profile. Use `3p` in a profile that says what the app connects to, or `1p` in a profile that leaves the device on standard Claude Desktop. The app then ignores the Enterprise Admin Console, and the machines that already moved leave the console's configuration at their next launch. Devices on versions before 4.16336.0 also need `disableDeploymentModeChooser`.

This shuts out your own console too. On a device that uses the admin console, the profile becomes the whole configuration, and the device stops using the console.